"The status check works, but where are the actual answers?" asks Tomás, a data analyst at a logistics firm. He sent Claude a bundle of shipment notes to summarize and has been checking on the job, yet he has not figured out how to reach the output.

His bundle is a Message Batch in the Claude API, a group of Message creation requests sent at once. The call he has been making is Retrieve a Message Batch:

```
GET /v1/messages/batches/{message_batch_id}
```

The response from that endpoint includes a field named `results_url`. To access the results of the Message Batch, a client makes a request to that `results_url`. Tomás therefore needs two steps: retrieve the batch by its ID, then read `results_url` from the response and send a request to it.